Drops can show up in a Claude Messages API response even when the model handling the request has no preserved thinking and so never compares the history with what produced each `thinking` block. Those drops come from the model check, which asks only whether the current model can read the block. They are still reported when the request sends the `thinking-binding-controls-2026-08-01` beta header along with an object that is otherwise a no-op on such a model: `thinking.block_binding`.